An electronics distributor emails buyers a parts comparison once its Claude Managed Agents (beta) agent finishes reading datasheets in a dynamic workflow run. Sending at `workflow_run.status_ended` went out too early, before the agent had reacted to the run.

The better signal is a `session.status_idle` whose `stop_reason` is `end_turn`. The session withholds that idle until the agent has read the run's ending notice, the off-stream message the server sends it when a run ends. The work is done at the first such idle with no run open. An idle that the client's own request causes, such as an interrupt, doesn't count. The agent can also start another run during its turn on the notice, so check for open runs again. In this Python branch, `open_runs` holds runs created but not yet ended:

```python
case "session.status_idle":
    if not open_runs and event.stop_reason.type == "end_turn":
        break
```